**Null, empty and omitted values on a telemetry destination**

A telemetry destination in the Claude API is an organization's registered OpenTelemetry collector endpoint. Several of its settings react differently to `null`, to an empty array and to being left out, so the cases are worth comparing.

| Setting | On create | On update |
|---|---|---|
| `traces.content_mode` | The default is `"metadata_only"`. | `null` sets `"metadata_only"`. |
| `traces.endpoint_url` | `null` is the same as omitting it. | `null` removes it. |
| `traces.max_content_bytes` | Omitting it is the same as `null`. | `null` sets no bound. |
| `workspaces.workspace_ids` | Omitting it starts an empty list. | An array replaces the whole list. |

In `"metadata_only"` mode, exported spans hold identifiers, timing, status, token counts and similar metadata, without prompt text, completion text, or tool inputs and outputs.

`traces.endpoint_url` is a full URL for collectors that use a custom traces path. Once it is removed, the API posts traces to the destination's `endpoint_url` with `/v1/traces` added to the end. Changing only this URL leaves the registered headers in place.

`traces.max_content_bytes` caps the content bytes in one span. With no bound set, the API's own maximum is the only limit.

For `workspace_ids`, an update with an empty array empties the list, while an update that omits the field and keeps the same `type` changes nothing. Workspaces that remain in a replacement array retain their entries and `created_at` values. Setting `type: "all"` in an update also empties the list.

One trace setting refuses `null` altogether: `traces.enabled`, which controls whether the destination receives traces.